**Installing the `ant` CLI with curl or Homebrew**

`ant` is Anthropic's command-line tool, used for tasks such as signing in to the Claude API. The curl install command works on macOS, Linux, and Windows Subsystem for Linux (WSL):

```bash
curl -fsSL https://platform.claude.com/install/ant.sh | sh
```

Homebrew is a second option for macOS:

```bash
brew install anthropics/tap/ant
```

Either command installs the CLI, so a Mac user can choose between them.